**What a Claude Cowork project contains**

Every Claude Cowork project has four things of its own:

- **Instructions:** tone, formatting, or rules that guide how Claude works on all tasks in the project.
- **Scheduled tasks:** recurring tasks specific to the project.
- **Context:** a local folder, a linked chat project, or a pasted URL for Claude to reference.
- **Memory:** context Claude remembers from your work within the project.